"Key Imports" is the first item in the quick reference of the Python MCP Server Implementation Guide, part of the mcp-builder skill in Anthropic's anthropics/skills repository. It lists five import lines for a Python MCP (Model Context Protocol) server. They bring in FastMCP from the MCP Python SDK, four names from Pydantic, four from `typing`, the `Enum` class and the `httpx` module.

```python
from mcp.server.fastmcp import FastMCP
from pydantic import BaseModel, Field, field_validator, ConfigDict
from typing import Optional, List, Dict, Any
from enum import Enum
import httpx
```